A message posted in Slack within the last few seconds might be missing from search results, so an empty result does not settle whether it was sent. The cause is that Slack search does not operate in real time. To get the newest messages, an agent should read the channel with the tool `slack_read_channel`. This warning and its workaround appear in the slack-search skill, which is included in the Slack plugin of anthropics/knowledge-work-plugins.